An IT administrator, Kwame, gets a message from a marketing coordinator: "I can see the settings for Claude in our channel, but I can't edit the one I want. Is it broken?" A second colleague asks whether only administrators are allowed to look.

Both questions concern the Configure page in Claude Tag, the per-channel page where features such as connections, memory, channel instructions, untagged replies and routines are shown and managed. It opens from the Configure link under any Claude reply.

Opening it takes two things: being a full member of the channel and being signed in to the organization's Claude account. Any person who meets both conditions can open it, so the second colleague can look. Changing things is a separate matter. What someone can change on the page depends on how the organization has set it up, so Kwame explains that seeing a setting does not guarantee the ability to edit it.